Someone who wants Claude to act as a specialist in a particular role, for a particular team and company, can use plugins made for that purpose. Anthropic keeps a set of them, designed for Claude Cowork and working with Claude Code as well, in the GitHub repository named anthropics/knowledge-work-plugins. Each plugin there targets one job function, such as sales, legal or finance.